**Above or below the given line?**

An off-by-one mistake is easy to make in code that executes Claude's requests to add text to an existing file. The rule for the Claude Messages API text editor tool (`str_replace_based_edit_tool`) is that new text lands after the stated line. Text meant to sit between lines 3 and 4 is requested with the number 3, and text meant to precede line 1 is requested with 0. That number arrives as `insert_line`, next to `path` and `insert_text`, in the `insert` command.